**Synced skills in Claude Code**

A skill is a set of instructions in a `SKILL.md` file that Claude uses when relevant or that a person invokes with `/skill-name`. Most skills in Claude Code are local files. A synced skill is different because it belongs to a claude.ai account.

Claude Code loads the skills enabled for the account without any setup in three kinds of session: Cowork sessions, cloud sessions, and terminal sessions signed in with a claude.ai account. The set draws on three origins:

- skills the user creates or turns on in claude.ai settings
- skills the user's organization provides there
- Anthropic's built-in skills, such as `pdf` and `xlsx`

Membership in that set is mostly adjustable. Turning a skill on or off in the skills settings on claude.ai changes whether it syncs. The exception is a group of Anthropic's own skills, `pdf` and `xlsx` among them, which always sync.

In the terminal, delivery happens at startup: when a session signed in with a claude.ai account begins, Claude Code downloads the account's skills in the background. Terminal syncing requires Claude Code v2.1.273 or later, and certain terminal sessions never sync, such as one that has only an API key.

The origin of a synced skill affects how it is treated. Claude Code fetches it from the account instead of reading a file that the user wrote on the machine where the session runs. For that reason, Claude Code applies rules to synced skills that do not apply to skills stored in local locations such as `~/.claude/skills/` or a project's `.claude/skills/`.